Several tool calls can be handled on Claude Platform in two different ways. Claude may issue them together in one response, for example a weather lookup and a flight lookup at once, and this is parallel tool use. Claude may also invoke your tools from code running in the code execution container, so that each call does not need its own model round trip. That second approach is programmatic tool calling.